Disagreeing with a finding from automated safety monitoring still calls for an answer. Under the Enterprise Frontier Safeguards beta, a team that believes a Safety Case (a potential policy violation sent for its review) is mistaken replies with `no_violation`. Any reply, whichever outcome it reports, confirms that the team has investigated and found the cause, and that it acted to prevent a repeat where a violation occurred. That reply is called the Safety Case Response.